`registration_pending` troubleshooting in the Claude Platform Plugins API is the next stop when your check shows that an upload was stored but members cannot use the plugin's skills. Registration with claude.ai is the step that makes a version's skills usable, and no field shows whether a stored upload completed it. An upload that failed in another way can leave it incomplete too, so the steps apply even if you never received that error. Rule out the version's scan and the plugin's installation settings first.